**I've done performance tuning for years: find the hot spot, patch it, measure. Does cutting Claude API spend need anything between the profile and the patch?**

One step, which is sizing. After profiling where the tokens go and before touching code, give every lever the profile makes applicable a savings ceiling, meaning the most it could save. Those ceilings let you order the shortlist. When you write them up, an estimate and a measurement must not look the same. Dollar ranges labeled `measured` require usage and cost reports. App-side `usage` logs or a reported bill total support a percentage of the bill, and a pure code read supports relative buckets only. Drop levers your platform doesn't support before sizing.